For a hackathon demo, Noor wants words to show up on a web page while she talks into her laptop microphone. Her first instinct is to open one long connection and pour audio through it.

The Scribe skill in the partner-built Zoom plugin says otherwise. Zoom Scribe is file-oriented, so a browser microphone experience should be modeled as repeated short uploads rather than a long-lived stream. The recommended pattern has five steps:

1. Capture browser microphone audio with `MediaRecorder`.
2. Flush short chunks to the backend.
3. Submit each chunk through the async fast-mode wrapper.
4. Poll by request ID.
5. Append transcript chunks in order.

This is pseudo-streaming over file uploads. The skill accepts it for a lightweight browser demo like Noor's but says it is not the preferred production design for live audio capture.